**Q: Can I pick up an earlier workflow run in the TypeScript Agent SDK without redoing everything? Ideally tomorrow, from a fresh session.**

Resuming is possible, but a fresh session won't work. The `Workflow` tool (Agent SDK v0.3.149 and later) has a `resumeFromRunId` field that takes the run ID of a prior `Workflow` invocation, and it works only within the same session.

On resume, `agent()` calls in the workflow script that already completed and whose inputs are unchanged usually return cached results. The rest run live. Caching is usual rather than guaranteed, so some completed calls can run again. The call still needs at least one of `script`, `name` or `scriptPath`.